**How to speak Claude's streamed reply one sentence at a time with ElevenLabs (Python)**

The Claude Cookbook notebook "Low latency voice assistant with ElevenLabs" (published November 24, 2025) starts text-to-speech (TTS) before Claude has finished answering. It uses the `anthropic` and `elevenlabs` Python SDKs. The code assumes that `anthropic_client`, `elevenlabs_client`, a chosen `VOICE_ID` and a `transcription` of the user's speech already exist.

1. Stream the reply from `claude-haiku-5-5` and add each piece of text to a buffer.
2. When the buffer contains `.`, `!` or `?`, split it. All elements but the last are finished sentences, and the last becomes the new buffer.
3. Synthesize each finished sentence, collect its chunks in an `io.BytesIO()`, and append the bytes to a list.
4. After the stream closes, synthesize whatever is left in the buffer, so that text without closing punctuation is still spoken.
5. Join the list for playback.

```python
import io
import re
from IPython.display import Audio

sentence_pattern = re.compile(r"[.!?]+")
sentence_buffer = ""
audio_chunks = []

def speak(sentence):
    audio_gen = elevenlabs_client.text_to_speech.stream(
        voice_id=VOICE_ID,
        output_format="mp3_44100_128",  # Free tier format
        text=sentence,
        model_id="eleven_turbo_v2_5",
    )
    sentence_audio = io.BytesIO()
    for chunk in audio_gen:
        sentence_audio.write(chunk)
    audio_chunks.append(sentence_audio.getvalue())

with anthropic_client.messages.stream(
    model="claude-haiku-5-5",
    max_tokens=1000,
    output_config={"effort": "low"},
    messages=[{"role": "user", "content": transcription.text}],
) as stream:
    for text in stream.text_stream:
        sentence_buffer += text
        if sentence_pattern.search(sentence_buffer):
            sentences = sentence_pattern.split(sentence_buffer)
            for i in range(len(sentences) - 1):
                complete_sentence = sentences[i].strip()
                if complete_sentence:
                    speak(complete_sentence)
            sentence_buffer = sentences[-1]

if sentence_buffer.strip():
    speak(sentence_buffer.strip())

Audio(b"".join(audio_chunks))
```

The `speak` helper only groups a call that the notebook writes out twice. Its settings are the notebook's: the `eleven_turbo_v2_5` model and `mp3_44100_128` output, which the notebook marks as the free tier format. Each sentence is synthesized independently in this pattern, so the combined audio sounds disconnected.